**Before I retry a refused Claude request on another model, which fields do I inspect to work out what's worth trying?**

Three signals on the refused response decide it under fallback credit (beta, header `fallback-credit-2026-07-01`). A set `stop_details.fallback_credit_token` enables both retries that carry the token. An explicit `false` in `stop_details.fallback_has_prefill_claim` removes the retry that continues the partial response. Any `server_tool_use` or `mcp_tool_use` block removes the tokenless retry, which would run those tools again. In Python, where `continuation()` is your helper that turns the partial content into an assistant message:

```python
details = response.stop_details
token = details.fallback_credit_token
attempts = []
if token:
    if details.fallback_has_prefill_claim is not False:
        attempts.append(([*messages, continuation(response.content)], token))
    attempts.append((messages, token))
types = {block.type for block in response.content}
if types.isdisjoint({"server_tool_use", "mcp_tool_use"}):
    attempts.append((messages, None))
```